**Q: How can I tell whether adding XML tags does anything for my own prompt?**

Run a before-and-after comparison on a prompt with at least two parts, such as your instructions and a document. XML tags are labels in angle brackets, like `<instructions>`, that mark each part for Claude.

1. Send the prompt to Claude without tags, and save the reply.
2. Wrap each part in a tag that says what the part is. Leave the rest of the prompt as it is.
3. Send the prompt again with the same text filled in.

Then compare the two replies and check whether Claude mixed up any parts, for instance by summarizing the wrong document. Claude's replies vary, so treat a single comparison in your Claude Platform app as only a start.